**I spend half my week fixing AI-generated spreadsheets and decks. What evidence did Anthropic give that Claude Opus 4.6's first drafts are any better?**

Anthropic said on February 5, 2026 that with Claude Opus 4.6, structured outputs like spreadsheets and presentations come out right more often on the first pass. It measures creation with two evaluations: GDPval-AA, which covers complex knowledge work, and its internal Real-World Finance evaluation.

It also showed side-by-side first-pass outputs from Claude Opus 4.5 and Claude Opus 4.6 on a commercial due diligence task, evaluating a potential acquisition. Anthropic described that as the kind of work that would typically take a senior analyst two to three weeks to complete.